A ski resort's guest-messaging service validates every API reply against a strict schema before forwarding it by SMS. The schema allows only text items. After automatic summarizing was switched on for long threads, a few replies began failing validation on their first element.

Those replies are turns where threshold compaction fired. This Messages API beta (`compact-2026-01-12`) is enabled by a `compact_20260112` edit, and when it triggers, the assistant response's `content` array begins with a `compaction` block:

```json
{
  "content": [
    {"type": "compaction", "content": "Summary of the conversation: The guest asked about lift passes..."},
    {"type": "text", "text": "Based on our conversation so far..."}
  ]
}
```

The schema needs a second shape with `type` set to `"compaction"` and a `content` field, which is `null` when no summary is generated. The service should text the guest only the `text` block, because a summary isn't meant for end users, and should send the `compaction` block back on later requests.